Four standing rules take priority over convenience when Claude orchestrates a migration with Anthropic's Claude Code Migration Kit. Reviewers are adversarial and separate, the rulebook stays read-only inside loops, workflows end at sign-off gates, and queues are kept on disk. The kit's `CLAUDE.md` defines the standing rules, while its `README.md` defines the process. Reading both before taking any action is an instruction of the `code-migration` skill, which locates them through a `[kit path]` placeholder filled in at installation.